`CLA.md`, a file in Anthropic's GitHub repository `anthropics/claude-for-financial-advisors`, is an Individual Contributor License Agreement, version 2.2. It covers the Claude for Financial Advisors project, a plugin that gives financial advisors ready-to-run workflows for Claude Cowork. The agreement identifies the project as owned and managed by Anthropic, PBC, and refers to Anthropic throughout as the "Company."